**Two machines, two cleanups after `org:admin` work**

Signing in to a Claude Console organization with `ant auth login --profile admin --admin` changes state that outlasts the task. The `admin` profile becomes the `ant` CLI's active profile for your other shells too, and clients in them that rely on the active profile, the CLI included, can run as an admin until you switch back. The accompanying `unset ANTHROPIC_API_KEY` and `export ANTHROPIC_AUTH_TOKEN=...` affect only the shell where you typed them. The table follows two cases.

| | Everyday laptop | Freshly set up machine |
| --- | --- | --- |
| Profiles | `default` and `admin` | `admin` only |
| Active profile fix | `ant profile activate default` | `ant auth logout --all` |
| Credential | Still on disk; `ant auth logout --profile admin` deletes it if the next admin session won't need it | Removed along with every profile |
| Tokens on the server | Revoked by the `--profile` logout | Revoked by the `--all` logout |

On the fresh machine there is nothing to switch to, so `--all` is what stops `admin` from staying active. On the laptop, `--all` would wipe `default` as well, and the single-profile logout is the narrower tool.

The admin shell needs separate attention on both machines. While the token is exported there and the key variable is unset, the SDK and the CLI send that token with each call regardless of the active profile, so switching profiles doesn't change what that shell sends. A set `ANTHROPIC_API_KEY` takes precedence over the token. Either close the shell, or keep it by unsetting `ANTHROPIC_AUTH_TOKEN` and setting `ANTHROPIC_API_KEY` again if you use it.